A sales trainer at a furniture company wants new hires to click through a presentation and pick the topics they need, with a voice talking over each slide. She has the ideas but dreads writing the script, designing slides, finding footage and connecting the menus one by one.

The Claude marketplace lists a plugin for this kind of work: myiDecide Builder, made by iDecide Interactive. It builds and edits interactive myiDecide presentations directly in the myiDecide Builder. Its listing names five areas that it covers: script, bespoke slide design, stock video, narration and menu wiring. Those match the pieces on her list, from the words to the menus. To get it, she opens the plugin's page at claude.com/marketplace/plugins/myidecide-builder and selects "Add to Claude".